**Could a workflow run go back to running or idle after `workflow_run.status_ended`? I'd like to free my per-run state there.**

No further status event will come for that run. In Claude Managed Agents (beta), `workflow_run.status_ended` is always the last status event of a dynamic workflow run, so neither `workflow_run.status_running` nor `workflow_run.status_idle` follows it.

The event carries two fields. `workflow_run_id` tells you which run ended, and `result` tells you how it ended. Read `result.type` first: `completed` means the workflow finished (which isn't a sign that the work passed), `stopped` means the agent stopped the run or the session was archived, and `error` means the run couldn't finish. Record that outcome before you release the status you keep for the run.